**Gardeners who come back after the weekend**

In a plant-care app, people ask Claude a burst of questions, try the advice, and report back hours or days later. Of 100 pauses longer than 5 minutes, 72 also last more than an hour. The developer expects that paying for longer retention of the chat history will lower the bill.

It won't. Claude prompt caching has a 5-minute default and a 1-hour duration, and a gap over an hour expires both. The next request then re-writes the whole cached prefix, at 2x the input price on the 1-hour setting and 1.25x on the default.

The rule holds for any Claude model: when about 60% or more of the pauses longer than 5 minutes also run past an hour, stay on the 5-minute default. At 72%, this app is past that line.